**Q: So I listed my memories with the `anthropic_beta_memories` data source and all the paths look fine, but every `content` is null. What am I missing?**

You are seeing the default `view`. In the Anthropic Terraform provider, the `view` argument of `anthropic_beta_memories` decides whether each memory in the response includes its `content`. It takes "basic" or "full", and it defaults to `basic`, which sets `content` to `null`. Ask for `full` to get the text:

```hcl
data "anthropic_beta_memories" "with_text" {
  memory_store_id = "memstore_..."
  view            = "full"
}
```

With `full`, a page of results holds at most 20 items.